**How does Anthropic's founder's playbook say the definition of a founder has changed?**

Chapter 02 of "The founder's playbook: Building an AI-native startup", titled "What it means to be a founder is changing", starts from the old division of labor. Founders used to be defined by what they could do: technical founders wrote code, and non-technical founders ran business ops and closed deals. Anthropic's argument is that this split has broken down. In the playbook's words, the models, systems and AI agents available to founders in 2026 have dissolved the wall between "people who can build" and "people with ideas worth building."